**Q: I put `{ from: creator_subject }` in `inference.headers` on self-hosted Claude Managed Agents, calling Anthropic directly. Will that header go out?**

It won't. The server omits both creator sources from calls to an inference provider's own hostname. They exist for metering at your own model gateway, and they aren't meant for granting access.

When a call does go to your gateway, `creator_subject` carries the single sign-on subject of the person who created the session, or `server` for the server API key. Its partner, `creator_issuer`, carries the `issuer_url` of the creator's identity provider, or `cma` for the server API key. Because a subject can be an email address, have the gateway remove both headers before it forwards the call.